Priyanka is building the presenter controls for a sales training portal that runs on the Zoom Video SDK for Web. A "next slide" button sends a custom message to trainees, and she wants it enabled only when sending is actually possible.

Those messages use the command channel, and the SDK reports its state through the `command-channel-status` event. As the Zoom plugin's Web example in Anthropic's knowledge-work-plugins repository describes it, the event fires when the channel's connection status changes and passes a boolean. The value is true when the channel is connected, which is when it is safe to send commands, and false when it is disconnected.

```javascript
client.on('command-channel-status', (status) => {
    if (status) {
        // Safe to send commands now
    }
});
```

Priyanka can enable the button on true and disable it on false. She registers the listener after `client.join()` and `client.getCommandClient()`.